Claude in Chrome, a browser extension for paid Claude plan subscribers, can compare products that are sold on different websites. It reads the specifications from several product pages open in browser tabs, normalizes the data into consistent columns, and builds a comparison table in a Google Doc. Someone weighing four laptops, TVs or vacuums can then see them side by side in one document, without flipping between tabs to recall which model had the better battery life.